**Making a shell-inspection hook see every shell command**

Claude Code can execute commands through either of two built-in tools, particularly on Windows with Git Bash, where the PowerShell tool (in preview) and the Bash tool can be available side by side. A hook meant to examine shell commands therefore needs to cover both tool names. Writing its matcher as `Bash|PowerShell` accomplishes that.